**Await, one dict in, a JSON string out**

Code running in the code execution environment reached the developer's tools through a simple pattern in the Claude Cookbook example dated November 24, 2025. The Python written by `claude-sonnet-4-6` awaited a function named after the tool, passed all inputs in one dict, and received a JSON string that needed parsing before use. The lines below fetch the engineering department's employees that way. Calling tools as async Python functions from Claude's own code is programmatic tool calling (PTC), available in the Claude API's beta messages API with `advanced-tool-use-2025-11-20`.

```python
async def main():
    team_members_json = await get_team_members({'department': 'engineering'})
    team_members = json.loads(team_members_json)
    print(f"Found {len(team_members)} engineering team members")
```